**Q: Arguments for `find` in the Claude API beta browser toolset?**

There are two, defined in `BetaBrowserFindInput`. The required one is `query`, a string containing a natural-language description of the element or elements to find. The optional one is `tab_id`, a string or null naming the tab to act on; when it is omitted, the action runs on the active tab. The smallest input therefore needs only the description:

```json
{ "query": "add to cart button" }
```

This object goes in the `input` field of a `tool_use` block whose `name` is `"find"` and whose `toolset_name` is `"browser"`. The action returns up to 20 matches with element references.